Every quarter, a finance analyst at a logistics company builds a spreadsheet, retypes the highlights into slides, and then writes a formal report in a third program. She wants a single Python script that produces all three files.

Claude Skills fit this job. Anthropic provides Skills that let Claude create Excel, PowerPoint and PDF files, and they can be chained. The Claude Cookbook notebook "Claude Skills for financial applications" (published October 15, 2025) builds an automated reporting pipeline in this order:

1. The Excel Skill (`xlsx`) analyzes the data with calculations and charts.
2. The PowerPoint Skill (`pptx`) summarizes the insights in a presentation.
3. The PDF Skill (`pdf`) documents the process in a formal report.

To run it, she needs an Anthropic API key and the Anthropic Python SDK 2.0.0 or later. The notebook sets its model to `claude-sonnet-5-5`.